**Loud and quiet failures when Models calls skip the 2026-10-21 migration**

Of the Python, PHP and Ruby Claude SDKs, Ruby is the one whose mistake goes unnoticed. A model listing or retrieval runs without an exception, yet the request lacks its `anthropic-beta` header. PHP stops with `Error: Unknown named parameter $betas`. Python stops with a `TypeError`, which type checking can also catch beforehand. All three symptoms, seen in SDK releases for API version `2026-10-21`, share one cause: `betas` still being passed to the non-beta Models methods (`client.models`, or `$client->models` in PHP) rather than to the beta ones.